Code that consumes a cloud session's transcript from the Compliance API, offered to Claude Enterprise organizations, has three things to locate: the facts about the session, the messages, and whether more remain. Each message brings an `id`, a `role`, a `created_at` time, a `content` array, `sent_by_user_id` and `content_unavailable`, as this assistant message shows:

```json
{
  "id": "csev_01BcDeFgHjKmNpQrStUvWxY4",
  "role": "assistant",
  "created_at": "2026-07-01T17:04:06Z",
  "content": [
    {"type": "text", "text": "I'll start by reading the spreadsheet...", "truncated": false}
  ],
  "sent_by_user_id": null,
  "content_unavailable": false
}
```

The metadata arrives under `session`, the messages under `data`, and a `null` in `next_page` marks the final page.